**Q: I put my linter in a PostToolUse hook in Claude Code and assumed that a blocking exit would cancel a bad tool call. It didn't. What's going on?**

PostToolUse fires after a successful tool call, so by the time your hook runs, the tool has already done its work. Blocking at that point comes too late to stop the call. The hook is still useful, because it can feed text back to Claude, such as the problems your linter found. PostToolUse is the usual home for auto-formatting and auto-linting, so your linter is in a sensible place. For a check that has to prevent a call from happening at all, use PreToolUse, which fires before the tool call and can block it.